A controller at a nonprofit wants to report everything the organization used through Claude Meetings and assumes that one product filter will capture it.

It will capture only part. In the Claude platform's beta organization Analytics API, the `claude_meetings` value of `BetaAnalyticsUsageCostProductFilter`, the product filter type for usage and cost, means work that Claude Meetings runs for the organization rather than for a user account. Two kinds of usage land elsewhere.

First, some of that organization-level work is reported under `claude_code` instead, including work from before the organization's reports began to show `claude_meetings`. Second, other Claude Meetings usage, such as Claude using a member's connectors in a meeting, is reported as a member's own usage and not under `claude_meetings`. The controller should therefore present the `claude_meetings` figure as a partial view of Claude Meetings usage.